**`label` on a Claude Code mod's `Button` is not a hotkey**

`label` sets the text a Claude Code mod's `Button` displays and assigns no key to it. In this JavaScript, where `deleteNote` is the mod's own callback, typing the letter x doesn't press the button:

```javascript
Button({ key: 'delete-0', label: 'x', plain: true, onPress: deleteNote })
```

The user presses Tab until the button has the focus and then presses Enter. The `✕` on a pane's top border is a different thing, namely Claude Code's own mark for closing the pane.